**What data do I get per variant?**

For each CAD variant it generates in Autodesk Fusion, the design-space-explore skill in Claude for Manufacturing captures the parameter values that were applied, the mass, the volume, the bounding box, and every other property the model computed. These go into a manifest, with one row per variant, produced in the shape that the plugin's `trade-study-report` skill consumes. A property the model could not compute is recorded as absent, not as zero. The skill's reasoning is that a variant with no mass reading is unmeasured, and a zero would win a lower-is-better weight criterion outright.